Rosa manages the customer database for a regional furniture retailer, which runs on Salesforce. She already uses Claude for drafting emails and wonders whether there is an add-on built for the administrative side of her job.

The Claude marketplace on claude.com lists one called Cirra AI Salesforce Admin. Its description reads: "Salesforce admin plugin for use with the Cirra AI MCP Server." The plugin is therefore designed to work together with that server, and among the things it includes is a connector named Cirra AI, which connects to the address mcp.cirra.ai.

To get it, Rosa opens the plugin's page at claude.com/marketplace/plugins/cirra-ai-salesforce-admin and uses the "Add to Claude" link, which opens in a new tab. The same page lists the connector, the skills and the hook that come with the plugin.